Dmitri's team added a custom step to the proxy that their Claude Code sessions pass through, and that step can take a while. He wonders whether Kubernetes gives the pod enough time to shut down.

His step is a request hook on the Claude Code self-hosted Agent Proxy, and the hook has a timeout. The example Deployment sets `terminationGracePeriodSeconds` to 30. When the pod uses a request hook, the rule is to add 15 seconds to the hook's timeout and, if that total is more than 30 seconds, raise the field to the total.

Suppose Dmitri's hook has a timeout of 25 seconds. The sum is 40, which exceeds 30, so he changes the pod spec:

```yaml
terminationGracePeriodSeconds: 40
```

With a 10-second timeout the sum would be 25, and the value would stay at 30.